Nothing has arrived in three days. A developer at a toy design studio set up a listener, expecting finished chats from the studio's Claude Enterprise organization to be delivered to it for an end-of-season retrospective on how designers brainstormed.

Past records come from the Compliance API, and there the organization is the caller. The studio's code calls Anthropic's API after the fact and retrieves data such as chats, projects, and session transcripts for audit and export. The listener should become a client that makes those calls, polling if it needs regular updates.

Calls run in the opposite direction with Inference hooks, where Anthropic contacts the organization's own HTTPS AI security server before inference runs. A server that archives each transcript and always returns `allow` is a push-based alternative to polling. Its requests never include system prompts or tool definitions, and the feature is limited to Claude Enterprise organizations.